Marta, office manager at a landscaping firm on a Claude Team plan, keeps a simple list of which outside companies sit behind the tools her crews use. Her foremen check the forecast and job locations in Claude, and she wants to know whose name to write down and whose terms apply.

The entry is Google. Claude's maps and weather content is powered by Google Maps, and the data sent to Google for that content is subject to Google's privacy policy. That data consists of generic search requests that Claude makes from users' queries, users' IP addresses, and location data for users who have consented. The prompts themselves aren't sent to Google. Maps are on by default on Team plans, while on Enterprise plans an Owner or Primary Owner enables them in Organization settings > Capabilities.